Suppose a Claude Agent SDK agent should return a company's name, founding year and headquarters, with the name as the one required field. That shape can be written out as a literal, shown here as a Python dictionary:

```python
schema = {
    "type": "object",
    "properties": {
        "company_name": {"type": "string"},
        "founded_year": {"type": "number"},
        "headquarters": {"type": "string"},
    },
    "required": ["company_name"],
}
```

TypeScript expresses the same thing as a plain object. In either language, this literal is the JSON Schema that the structured outputs feature validates the agent's answer against.